**I added `ANTHROPIC_DEFAULT_MODEL` to my shell, figuring it only touches brand-new sessions. But my resumed conversations moved to that model too. Is that intended?**

Yes. When `ANTHROPIC_DEFAULT_MODEL` sets your starting model in Claude Code (v2.1.236 or later), sessions you reopen with `claude --resume` or `--continue` start on that model as well, rather than on the one they were saved on.

This holds only when the variable actually takes effect. That requires that no model is selected by `--model`, `ANTHROPIC_MODEL`, a `model` value in any settings file, or an organization default model, and that Claude Code isn't ignoring the variable, as it does for values such as `haiku` or `opusplan`. To resume on a model you choose, pass `--model` or set `ANTHROPIC_MODEL`.